Hackathons and internal champions are the tools Anthropic suggests for driving adoption of agentic coding once an organization is ready to scale, which it should do deliberately. That stage comes last. Before it, Anthropic advises beginning with a small pilot group, then developing internal expertise, then putting in place the infrastructure for success. This sequence is the recommendation of the guide "Scaling agentic coding across your organization" (insights as of August 2025).